Bringing up the server but not the rest of the stack is the goal once a restored database is in place for self-hosted Claude Managed Agents on Docker Compose. Name only the server's service, `cma-server`, in the command:

```bash
docker compose up --build -d cma-server
```

Stacks that use `docker-compose.scale.yml` should have their load balancer started too, which you do by putting `lb` at the end. If the old release predates 0.16.0, substitute that release's earlier service and command names.